**Q: Our customer holds their own bucket under Enterprise Frontier Safeguards. I assume their data keeps going to that bucket after we route them through our non-EFS workspace?**

That assumption is wrong. On Claude Platform, the workspace without Enterprise Frontier Safeguards (EFS) uses neither the customer's own bucket nor their key. Requests sent through it fall under that workspace's own settings for storage, retention, and Anthropic Human Review.

The bucket doesn't follow the traffic. For a customer with a customer-held bucket, the bucket and any key remain attached to the customer's linked workspace, meaning the workspace linked to their user profile, after you move the requests.